**Q: I'm new to Claude Enterprise plugins and I keep mixing up skills, commands and agents. They all sound like "extra instructions" to me. How do they differ?**

The easiest way to separate these three plugin components is to look at how each one comes into play.

A skill is a set of instructions and files, and Claude loads it when a task calls for it. A command is a saved prompt that a member runs deliberately, by typing `/` followed by the command's name. An agent is a helper assistant that has its own instructions, and Claude can hand it part of a task.

A plugin, the package that extends Claude for a Claude Enterprise organization's members, can include any mix of the three, alongside hooks, MCP servers and CLIs.